**Scripting a deploy gate around the cma-server secret check. What signals success?**

You get two signals. A passing run of `cma-server validate-store`, the command that tests the secret manager setup of a self-hosted Claude Managed Agents server, exits with code `0`, and its output ends with a line that says `pass`.

Where the gate runs matters, because the command needs the server's location and environment. For a server on a host, run it on that host:

```bash
./cma-server validate-store -config /etc/cma-server/config.yaml
```

For a server on Kubernetes, make the same command a Job, and run that Job under the server's service account. The check creates, reads, and deletes a test secret under your configured prefix, and it leaves the server unstarted.